Leftover credentials in a container's environment can override a correct federation setup. The Anthropic SDK skips the Workload Identity Federation exchange, in which an identity provider's JWT is traded for an Anthropic token, if it finds `ANTHROPIC_API_KEY` or `ANTHROPIC_AUTH_TOKEN` set. Emptying the value is not a safe workaround, because an exported empty credential variable can still take its place in the precedence order and cause an empty-credential authentication failure.

```bash
# Avoid: the variable stays exported and can still win
export ANTHROPIC_API_KEY=""

# Use this
unset ANTHROPIC_API_KEY
```